Add, stir, flip, reduce heat and remove are actions that appear on a live timeline sequenced across burners. To produce that timeline, Claude first extracts ingredients, steps, times and temperatures from a recipe supplied as a photo, a URL or voice input. It organizes them into prep steps, cooking steps and components like protein, sauce and sides. Anthropic's case study describes this sequence as part of a typical session with the kitchen device from Gambit Robotics.